`incomplete_content` is where a cut-off block appears when `betaAutoResumeMiddleware` in the Anthropic TypeScript SDK cannot resume a turn. The middleware normally finishes turns that stop early, but resumption can be impossible, for example because `max_tokens` is too small. The block that was cut off is then in `incomplete_content` and not in `content`. A failure is handled differently: if a request that resumes the turn fails, the call throws that request's error.